A request for a pie chart or a donut chart in Claude Code may come back as ranked bars, or as a segmented bar with its values printed. That substitution was introduced on October 30, 2026, in version 2.1.314. The release also added guidance on tick labels: write y-axis numbers out in full below 10,000, and horizontal ones below a million if there is room. Both behaviors came from updates to the bundled dataviz skill.